One model disregards a finished job's output more often when a user's message is packed alongside it. The usual practice with async tools on the Claude Messages API is to place a ready late `tool_result` before the user's text in a single message. For this model the two are split: the result goes in its own request, and the user's text waits until Claude has responded. The model that needs this ordering is Claude Haiku 5.5.